**Keeping the index and issues list current every morning**

Documents land in a data room every day during diligence, so the document index and issues list need regular refreshing. Claude Cowork can repeat a saved custom skill like `/data-room-review` against the connected room every day at 7am during the diligence window. Claude can reach a local folder during such a run only while that computer is on and awake and the Claude desktop app is open. The feature is the scheduled task, created by asking Claude or from Scheduled in the sidebar.